**GitHub in projects on an organization's server**

**GitHub** in projects on your organization's server is the place to add a repository when a Cowork project's GitHub file copies stayed on your computer, provided the server offers that repository. If it doesn't, upload the files you need. One cleanup step matters: when you add a repository whose copies already went to the server, delete those copies from the project, because **Sync now**, the command that fetches the newest repository version, doesn't update them. This concerns organizations that deploy Claude Desktop with their own model provider and have set up the GitHub connector.